**We use Claude through more than one cloud. Which flag of the Rust SDK goes with which provider? `aws` vs. `bedrock` and `vertex` vs. `google-cloud` look like duplicates to me.**

They aren't duplicates. Each of these Cargo features of the Anthropic Rust SDK (in beta) adds clients for a different platform, and you import the matching module from `anthropic::platforms`:

| Feature | Platform | Module |
| --- | --- | --- |
| `bedrock` | Amazon Bedrock (`bedrock-mantle`) | `bedrock_mantle` |
| `bedrock` | Amazon Bedrock (`bedrock-runtime`) | `bedrock` |
| `aws` | Claude Platform on AWS | `aws` |
| `vertex` | Claude Models on Google Cloud (Google managed) | `vertex` |
| `google-cloud` | Claude Models on Google Cloud (Anthropic managed) | `google_cloud` |
| `foundry` | Microsoft Foundry | `foundry` |

For Microsoft Foundry, for instance:

```bash
cargo add anthropic --features foundry
```